**Decision guide: which part of Claude for legal teams fits the need?**

Anthropic's Claude for legal teams page presents several ways to put Claude to work. The choice depends on where the work happens and what the team wants to change.

**If lawyers want help in the document they are drafting,** the option is Claude for Microsoft 365. Anthropic's reasoning is that "Word is where legal work gets done." Inside Word, Claude does full redlining with tracked changes, compares documents, and performs MSA-scale review, meaning review at the scale of a master services agreement, and the lawyer does not have to leave the document.

**If the team wants Claude tuned to a practice area,** the option is legal plugins, which combine tools, skills, and integrations. Anthropic lists plugins for contract review, NDA (non-disclosure agreement) triage, compliance workflows, and more, and says every one can be configured to an organization's playbook and risk tolerances.

**If the goal is to have Claude inside an existing system or product,** the option is the platform. The API or the Agent SDK brings Claude into contract lifecycle management, matter management, or e-discovery systems, and a legal platform or product can embed Claude by the same means.

**If the team wants to connect the tools it already uses,** it can browse plugins in one place. Anthropic describes this as connecting Claude to a team's legal ecosystem, and it covers legal research, document management, and contract tools.